# Questions about reinstalling, rolling back and removing the Claude Science desktop app

Claude Science is now in Claude, and the standalone Claude Science desktop app has closed. Saved work isn't deleted when access ends.

**My Mac shows the icon crossed out. Can I get the right build?**
No. A crossed-out icon, or a macOS message that the application isn't supported, means this copy is for the other kind of Mac and can't run on yours. The app is no longer offered for download.

**Windows says the app wasn't installed because the file could not be confirmed, yet it runs. Which is true?**
Both are. The copy you opened keeps running without being installed, and no fresh download is available. Where an IT team distributes the app, ask them why the PC couldn't confirm the file.

**On Linux, `claude-science update` left me with a `Sandbox unavailable:` error. Can I roll back?**
Going back to version 0.1.70 is possible when the error says that bubblewrap (`bwrap`) isn't in a system folder or that socat is required. These are the sandbox's two dependencies. One risk comes with it: if Anthropic requires a later version, Claude doesn't reply on 0.1.70 until you update.

**How do I take the app off a Linux machine?**
Stop it, then delete the command. Under Windows Subsystem for Linux (WSL), use the Ubuntu terminal.

```bash
claude-science stop
rm ~/.local/bin/claude-science
```

For an install in another location, `command -v claude-science` prints the path.

**Does that delete my projects?**
It doesn't, because uninstalling keeps the data folder. To remove the data too, add your work to Claude at claude.ai/move-claude-science first, copy any other files you want to keep, and only then delete `~/.claude-science`.